`external_key_id` (the customer-managed encryption key configuration) and `user_profile_id` (the attached user profile) cannot be changed once set on an `anthropic_workspace` resource in the Anthropic Terraform provider. To use a different value, create a new workspace as another `anthropic_workspace` resource and move over to it. A value not known until apply, such as the `id` of a resource the same plan creates, passes the plan; if it turns out to be different, the apply fails and the workspace stays as it is. A workspace and its key must have the same user profile, or both have none.